Crash reports for a mobile puzzle game go to a triage assistant built on Claude Managed Agents (beta). Its developer asks the main agent to look up a commit directly and finds it has no GitHub tools, although its researcher helper reads the repository fine.

MCP servers are agent-scoped: each agent definition declares its own servers and tools. In this Python setup, only the researcher, a subagent (an agent the lead delegates to), declares GitHub:

```python
# researcher
mcp_servers=[{"type": "url", "name": "github", "url": "https://api.githubcopilot.com/mcp/"}],
tools=[{"type": "mcp_toolset", "mcp_server_name": "github"}],

# lead
tools=[{"type": "agent_toolset_20260401"}],
```

The lead therefore reaches GitHub only by delegating. To give it direct access, declare the server in its own definition as well.

Inline agents work differently. They are unsaved agents defined when work is handed out, so they have no definition and use the MCP servers and tools of the agent that the session runs.